**Monday's change, Tuesday's broken page**

An agent edits a web application in one session and picks the work up again in another. Something the earlier session broke may be invisible in a review of the code, yet a check run in the browser exposes it. Verifying only after implementing changes is therefore not enough for Claude API computer use agents whose work spans multiple sessions. The practice to adopt is end-to-end verification at the opening of every session.